An Owner at a retail chain runs an organization-wide move from standalone Claude Design (claude.ai/design) to Claude. Several design systems stay behind, and two entries in the results carry no name at all, so he can't tell whom to email.

The move results list each design system that can't move, with a short reason. Anyone who can edit a design system can fix problems with its files or size; someone who can't edit it should ask its owner.

The unnamed entries are design systems he can't open. These show as "Private," with no name or owner, and that applies to Owners too. His way forward is to ask people across the organization to check their own design systems, using "Check" on the "Check whether this design system can move to Claude" card in the standalone version.